An airline-trivia chatbot for departure lounges is being tested on three Claude models, each reusing the same long instructions. The developer's forecast applies one flat discount to the reused text and does not match across models.

Prompt caching reads are priced as a share of each model's base input price, and the share depends on the model. It is 2.5% on Claude Fable 5.1, Claude Fable 5.2, Claude Mythos 5.1 and Claude Mythos 5.2. It is 5% on Claude Opus 5.5, Claude Opus 5.6, Claude Sonnet 5.5 and Claude Sonnet 5.6. Otherwise it is 10%.

The forecast needs one rate per model. Per million cached tokens read, Claude Fable 5.1 costs 2.5% of $10, or $0.25. Claude Opus 5.6 costs 5% of $4, or $0.20. Claude Sonnet 5.6 costs 5% of $2, or $0.10.